An astronomy club's Q&A bot prints "cache problem" or "all fine" after each Claude API call. Its Python author wrote a two-way check and cannot decide where a half-empty result belongs.

Cache diagnostics, which compares a request with the previous one to explain prompt cache misses, needs three branches. Below, `r2` is a response whose request set `previous_message_id` to an earlier response's `id`:

```python
if r2.diagnostics is None:
    print("No divergence detected.")
elif r2.diagnostics.cache_miss_reason is None:
    print("Comparison still pending.")
else:
    print(f"cache_miss_reason: {r2.diagnostics.cache_miss_reason.type}")
```

The first branch means no divergence was detected. The middle one is the half-empty result: the comparison was still running when the response was serialized, which can occur when a response starts very quickly. The bot should treat it as inconclusive and check the next turn. Only the last branch has a reason whose `type` can be read.